Adding `owner/*` to a Claude Tag Bundle has a side effect: access is removed for a repository in that GitHub organization that Claude's GitHub App no longer reaches. This is the exception to a general rule under which an update does not touch access that is missing from a read of the Bundle's repositories. Both the rule and its exception describe `POST /v1/organizations/claude_tag/bundles/{bundle_id}/repositories`, the beta Claude API endpoint called Update Bundle Repositories.